**PKCE code verifier: created and stored on click**

The PKCE code verifier is a random secret proving that your back end started a given approval. In Linked billing, a Claude Platform OAuth beta, creating it is the first thing your back end does after a customer clicks the "Link your Claude organization" button, together with creating a `state` value. Keep both on the back end, tied to the browser session and to the customer's record.